When the assistant rewrites a requirements draft on a later turn of a Claude Enterprise chat, the earlier and later texts belong to one artifact but are fetched separately. Each needs an identifier that points to a single version, and the artifact's unchanging `id` is the wrong one for that job. The Compliance API supplies the right value as `version_id` in the `artifacts` array of assistant messages. Send it to Download artifact content for the text or to Get artifact metadata for metadata only.